**Why closing and reopening didn't pick up the new version on Windows**

"I already quit it and started it again," says Olga, a paralegal whose Windows PC still runs the earlier Claude Desktop version after IT installed a newer one. Her firm has a third-party (3P) deployment, installs versions with its own tools, and this install landed while the app was open.

On Windows, quitting and reopening Claude Desktop without clicking **Relaunch to update** can start the earlier version again. Olga has two ways forward. She can click **Relaunch to update** in the sidebar, which shows for installs from the `.msix` package when `disableAutoUpdates` is set, and then open the app again if it stays closed. She can also sign out of Windows and back in, which moves her to the newer version. Quit-and-reopen is valid advice for macOS, so support scripts should word the Windows step separately.